A future in which every philanthropic organization, whatever its size or resources, can make more informed decisions and back innovative solutions to the world's most pressing challenges is the goal that Anthropic's case study attributes to one foundation. The route described is to treat AI both as an operational enabler, through internal-process tools such as the Claude-powered Grant Guardian, and as a programmatic lever, through support such as a Learning Hub that offers nonprofits workshops and other materials. The foundation working toward this goal is the Patrick J. McGovern Foundation (PJMF), a global philanthropy focused on AI and data for good.